**I've never written a skill for Claude and I don't live in a terminal. Is there something that will help me draft one?**

Try `skill-creator`, a skill that Anthropic provides. It drafts a skill together with you and then runs that draft on test prompts, so you can see how it performs. It's available in claude.ai as well as in Claude Code, Anthropic's command-line coding tool, so you can use it without the command line. A skill teaches Claude a workflow, including the sequence of steps, the defaults, and what good output looks like, and in a plugin it is written as a `SKILL.md` file.